Callers to a bicycle repair network dislike waiting, so operations manager Olu wants them to book a time for someone to call back. His developer asks which setting permits that scheduling in Zoom Contact Center. In the Zoom plugin's Contact Center reference, found in Anthropic's knowledge-work-plugins repository, the variable is `ZCC_SCHEDULED_CALLBACK_API_KEY`.

The reference describes its use as callback scheduling authorization and lists it as needed for scheduled callback flows, which is the feature Olu has in mind. Its location differs from those of the other standard `.env` keys. OAuth app credentials come from Zoom Marketplace, and entry IDs come from Contact Center Admin -> Flows -> Entry Points, but this key is found in the Contact Center campaign/flow callback configuration. Olu's developer copies it from there and stores it under the name `ZCC_SCHEDULED_CALLBACK_API_KEY`.